**Labeling telemetry from the Code tab in Claude Desktop**

An administrator who wants local Code tab sessions in Claude Desktop to report a department or a service name works through managed configuration: either a Claude Code MDM policy or a managed settings file. This route requires Claude Desktop v4.20458.0 or later used with a Claude account, and it doesn't apply if that policy or file sets `policyHelper`. The labels go under `env`, with custom attributes in `OTEL_RESOURCE_ATTRIBUTES` and the service name in `OTEL_SERVICE_NAME`. Either variable can be set alone.

```json
{"env": {"OTEL_RESOURCE_ATTRIBUTES": "department=engineering", "OTEL_SERVICE_NAME": "engineering-claude-code"}}
```